Permanently deleting an archived Smart Report (an aggregate usage analysis) removes its document, and whether it also left the organization's report list is reported separately in a field named `purge_confirmed`. Either an organization admin or the delegate who ran that report, a member with permission to run reports on a limited scope, performs the deletion. In results from `GET /v1/compliance/activities` on the Claude API, this event has the type `claude_insights_report_deleted`.